**How to share a Claude artifact across your organization without oversharing**

An artifact is work that Claude builds in a panel beside your chat, such as a doc, deck, design or dashboard, with its own page and link. These steps apply to Claude Team and Enterprise plans, where one of the sharing options is everyone in your organization.

1. **Read the artifact through first.** After an organization-wide share, any coworker can open it, including people who never received the link from you.
2. **Choose the audience.** Click Share at the top right of the artifact. When the work is meant for only a few people, share it with just those people instead of with everyone.
3. **Decide whether it should be browsable.** Explore (in beta) is a page on the web and in the desktop app where coworkers look through shared artifacts, and anything shared with everyone may appear there. Turn off Show on Explore in Share to keep yours off that page. Coworkers will then need the link to find it.
4. **Check the rules before sharing externally.** An owner of your organization decides whether members can share outside it. The owner also decides which kinds of artifacts members can use.
5. **Export when the destination is outside Claude.** If the work has to leave Claude, open Share or the artifact's title menu, choose Export, and pick the format that the destination needs.

Steps 2 and 3 control different things. The audience setting determines who can open the artifact, while Show on Explore determines whether coworkers can come across it by browsing.